Mateo, a student building a capstone project, works with Claude Code inside VS Code and picks up the same conversation over many evenings. He worries about two things: losing part of a session without knowing it, and reopening a session that is missing its beginning.

Claude Code 2.1.332 added a message for each case, in both VS Code and Desktop's Code tab. The first is a warning that appears when part of a session couldn't be saved, and it says how to save it with this command:

```
/compact
```

The second is a notice that appears when a resumed session's earlier messages weren't loaded. The terminal already showed that notice, and 2.1.332 brought it to these two places as well. When Mateo sees the save warning, he follows its instructions for `/compact`.